**Q: I have a call with outside counsel in an hour about one case, and my boss wants a view of everything by Friday. Which litigation-legal commands fit?**

You want two different commands from the Litigation Counsel Plugin in Anthropic's anthropics/claude-for-legal repository. For the call, run the single-matter briefing, replacing `[slug]` with that matter's identifier:

```
/litigation-legal:matter-briefing [slug]
```

It produces a deep briefing on one matter, meant to be read-ready before a call with the general counsel (GC) or outside counsel. For Friday's overview, run the portfolio rollup:

```
/litigation-legal:portfolio-status
```

That one reports risk distribution, upcoming deadlines and stale matters across the portfolio.